A support engineer at an appliance maker pastes a long repair manual into every request his voice assistant sends to Claude, along with the conversation so far. Callers notice a pause before each answer.

Latency on the Claude API depends on how many tokens the model has to process, so the Claude Cookbook's latency guide suggests a simple first step: send fewer input tokens. He starts by removing the parts of the prompt that the task doesn't use.

If the remaining manual is all necessary, the next best option is to store those tokens server-side so they aren't reprocessed or resent on every call. The Claude API has two features for this. Prompt caching stops the model from reprocessing the same prefix, which suits the unchanging manual. Message threads avoid resending the conversation, which suits the growing call history.